**Being stricter than your organization's managed settings**

An organization's managed settings usually win in Claude Code, yet a short list of keys lets a lower scope tighten a session. For those keys, the restrictive value counts even when it comes from a scope that couldn't otherwise override the managed one. Two examples accept `true` from any scope over a managed `false`: `disableRemoteControl`, on Claude Code v2.1.339 or later, and `disableClaudeAiConnectors`. The `--settings` flag can carry the value for a single session:

```bash
claude --settings '{"disableClaudeAiConnectors": true}'
```